A furniture retailer moved its warranty-ticket assistant from Claude Opus 4.8 to Claude Opus 5 by changing the model and nothing else. Answers are about as good as before, but the bill per ticket has climbed.

The likely suspect is the system prompt. In Anthropic's support-desk evaluation, prompts written for Claude Opus 4.8 cost 36% more per ticket on Claude Opus 5 than on Claude Opus 4.8, with no change in accuracy. That test used 44 support tickets and six system prompts, each adding one pattern common in older prompts to the same clean prompt.

What fits is a prompt audit: reviewing the prompt against the model that now runs it. The retailer should look for carried-over patterns such as "verify twice", "be maximally thorough", contradictory rules, or a hand-rolled scratchpad, remove them, and compare cost per ticket again on Claude Opus 5.